"Look left first" is the diagnostic rule for an underperforming success metric in a Claude Cowork rollout. The metrics for Claude Cowork, Anthropic's tool for delegating multi-step work to Claude, sit in three columns from left to right: "Are people using it?", "How deeply?" and "Is it paying off?" When any column is weak, an administrator checks the columns to its left before anything else. Low value almost always traces back to an upstream problem with adoption or engagement.